One of a fitness-club franchise's organizations started answering 404 when the nightly job asks for its Claude security results. The developer's workaround was to swap in the parent organization's key, assuming broader reach would get through. The same 404 came back.

A cause worth checking is whether the Security posture page, found in claude.ai Organization settings and headed Security Center, was turned off for that organization. In that state, the Compliance API's Security posture results endpoint returns 404 for the organization until the page is turned on, and even a key for the parent organization gets that 404. Changing keys does not help; someone whose role allows it has to turn the page on.

Other causes exist. Organizations outside Claude Enterprise and Claude Console organizations get 404, and so do some organizations that meet every availability condition with the page still on.